Subtitles for ninety films have to be translated before a festival opens, and the job is crawling. The developer added a pause between calls after running into the limits on how fast requests can be sent. The pipeline uses Claude Models on Google Cloud (Anthropic managed), the Claude API run by Anthropic and reached through a Google Cloud project.

The pause keeps the pipeline within its current rate limits, but it adds no capacity. A developer who needs more capacity on this offering can request higher rate limits. Anthropic's rate limits page for Claude Models on Google Cloud (Anthropic managed) is the place to look for making that request.

Rate limit matters are handled by Anthropic Support, at https://support.claude.com/en/articles/9015913-how-to-get-support. Although the traffic goes through a Google Cloud project, Google Cloud Support has a different scope: the Google Cloud account, access, and billing.